Writing a Claude API tool's JSON Schema yourself is necessary whenever nothing generates it for you. That happens when you take the manual approach to tool use, and when your SDK has no support for the beta Tool Runner, which builds schemas automatically. A PHP developer also writes the schema by hand: the PHP class takes that schema and pairs it with a closure that runs the tool. The class is named `BetaRunnableTool`.